**Decision guide: which control fits which concern in a Claude tool loop with thinking**

An agent built on the Claude API often answers one user message through several requests, calling tools and reading their results. That sequence is called a tool loop, and it forms one assistant turn. With thinking on, Claude reasons through the problem before answering. The controls around such a loop work at different scopes, so start from the concern.

| Concern | What applies |
| --- | --- |
| The size of a single request's response | `max_tokens`, which is enforced request by request |
| How much Claude does over the whole turn | A task budget, which gives Claude a target for the turn |
| Repeated input as the loop grows | Prompt caching, which stores thinking blocks with the tool results that follow them |
| How much reasoning the developer sees | A choice the developer makes when using thinking |

Choose a task budget when the question is about the complete piece of work, for example an inventory agent that checks several items before replying. Lowering `max_tokens` does not answer that question, because every new request in the loop is measured against the limit separately.

Consider caching when the loop is long. On every model, the thinking from earlier requests of the turn stays in the context, so switching models does not remove it. Caching covers those blocks together with the tool results after them.

One constraint applies across all of these choices: a turn runs with one thinking setting. Finish the turn before changing `thinking`. A mid-turn change returns no error, but the API serves that request with thinking off and cached messages miss.